Elena maintains an open-source library and asks Claude Code to find every caller of a deprecated date helper, work out which replacement suits each call, and update the code. Finding the callers is only the first of several steps that build on each other.

The built-in general-purpose subagent fits this job. A subagent is a specialized assistant working in its own context window, and general-purpose is the one for complex research, multi-step operations, and code modifications. Claude delegates to it when a task requires both exploration and modification, complex reasoning to interpret results, or multiple dependent steps. Elena's request involves all three.

General-purpose has every tool available to subagents, unlike the Explore subagent, which excludes Edit, Write, and NotebookEdit. By default it uses the parent conversation's model, following the subagent model order.